An organization on a HIPAA-ready Claude Enterprise plan that wants BAA coverage for tools its members run on their own machines can now ask for it without adopting zero data retention. BAA stands for business associate agreement. According to Anthropic's changelog entry "HIPAA coverage for local Claude Code and Claude Cowork", the two products eligible for this on-request coverage, when running locally, are Claude Code and Claude Cowork.